Mojo — Pocket Capture is a connector listed in the Claude marketplace. Once it is added to Claude, a user can talk in plain language to their own leads, their funnel and their capture setup, meaning the forms and capture points through which Pocket Capture collects leads in the field. The listing sums this up with the tagline "Talk to your leads, funnel, and capture setup."